**After a long session full of screenshots and attachments, Claude Code gave me "Request too large". How do I tell which fix to use?**

Look for the phrase `compacting cannot make it fit` in the message. If it isn't there, run `/compact`. For this error, which means the raw request body passed the API's 32MB limit, `/compact` helps because it drops the images and attachments that have accumulated in the conversation.

If the phrase does appear, the messages by themselves are over 32MB and `/compact` won't solve it. Press Esc twice to go back past the turn that added the large content, or run `/clear` to start fresh.